# Worked Example: Scopes for a Zoom Room Management Tool

Suppose a developer is building a tool for Cisco/Polycom rooms managed through Zoom's Conference Room Connector (CRC). The tool lists room templates, creates managed rooms, lists them, and fetches the participant identifier code. To find the OAuth scopes, the developer opens `skills/oauth/references/granular-scopes.md` in the Zoom plugin (`partner-built/zoom-plugin` in Anthropic's knowledge-work-plugins repository). That file maps Zoom API endpoints to granular scopes and points to https://developers.zoom.us/docs/integrations/oauth-scopes-granular/ as its origin.

**Templates.** List Room Templates is matched to `crc:read:list_rooms_templates`. The other template endpoints use the resource `rooms_template`: `crc:read:rooms_template` to get, `crc:write:rooms_template` to create, `crc:update:rooms_template` to update and `crc:delete:rooms_template` to delete.

**Rooms.** Create a Managed Room is matched to `crc:write:room`, and List Managed Rooms to `crc:read:list_rooms`. The tool does not get, update or delete rooms, so it leaves out `crc:read:room`, `crc:update:room` and `crc:delete:room`.

**Participant code.** Get participant identifier code is listed with `crc:read:participant_identifier_code:admin` and `crc:read:participant_identifier_code:master`.

Room and template scopes end in `:admin` or `:master`. At the `admin` level, the four calls correspond to:

```
crc:read:list_rooms_templates:admin
crc:write:room:admin
crc:read:list_rooms:admin
crc:read:participant_identifier_code:admin
```

Spelling matters when copying these strings. A single room is `room`, whereas a single template is `rooms_template`, with `rooms` in the plural.